To format code while working on `ant`, the official Claude Platform command-line tool, a contributor runs a single script from the anthropics/anthropic-cli repository on GitHub:

```sh
$ ./scripts/format
```

The formatter behind `./scripts/format` is the standard gofmt, which the contributing guide names as the code formatter that this repository uses.